**Two find-and-replace edits in a 0.x to 1.x upgrade**

Some breaking changes in the `anthropic` Python SDK 1.x come down to swapping one identifier for another. Code that referred to the beta PDF block parameter type `BetaBase64PDFBlockParam` now refers to `BetaRequestDocumentBlockParam`. Code that used the constant `READ_MAX_BYTES` now uses `DEFAULT_MAX_FILE_BYTES`. A search of the Claude API project shows whether either old name remains:

```bash
grep -rnE "BetaBase64PDFBlockParam|READ_MAX_BYTES" src/
```